**Q: I added a plugin to our Claude Tag Bundle through the API and the update succeeded, but the session already running in Slack doesn't have it. How long until it syncs?**

It won't sync into that session. With Update Bundle Plugins in the Claude Tag API (beta, Claude Enterprise only), the new list is used by sessions that start after the update. A session that keeps running doesn't gain an added plugin, so check your change in a session that started afterward.

Removal has a similar gap: a running session might keep a plugin that you took out of `plugin_ids`. Don't treat a successful update as confirmation that active sessions have lost the plugin.